**Change-impact note: moving Claude Code between kinds of account**

Claude Code can be used with API keys, on a consumer plan, or on Claude Enterprise, and its zero data retention (ZDR) status differs in each case. This note traces what happens as a team moves between them. Legacy ZDR here means the Claude API arrangement under which Anthropic does not store prompts or responses at rest after responding, except where needed to comply with law or combat misuse.

**Starting point: personal plans.** Developers on Claude Free, Pro, Max, or Ultra are using consumer products. Legacy ZDR excludes those plans for Claude Code and also for Claude's web, desktop, and mobile apps.

**Move one: API keys.** Once developers use keys from a Commercial organization, meaning an organization under Anthropic's Commercial Terms of Service, that organization's Legacy ZDR applies to Claude Code. The Anthropic account team must have enabled ZDR for that particular organization. One carve-out remains: if metrics logging is enabled in Claude Code, productivity data such as usage statistics may be retained.

**Move two: Claude Enterprise.** Legacy ZDR does not follow the team here. Claude Code on Claude Enterprise is served by a distinct ZDR offering with two conditions: the account must be a qualified Claude Enterprise account, and Anthropic must enable the offering separately. Its documentation, at https://code.claude.com/docs/en/zero-data-retention, applies to Claude Enterprise organizations only.

**What move two leaves unchanged.** That offering is the sole exception among the Claude Teams and Claude Enterprise product interfaces. The rest of those interfaces are not ZDR-eligible, and Claude Teams has no corresponding exception.